Three Python packages, numpy, scipy and pandas, have to be available for the model step of a trial forecast, the phase in which a Monte Carlo simulation is built. The skill will not add them, because it performs no installation at all. Apart from that step's needs, the scripts of Anthropic's clinical-trial-forecast skill for Claude Science, found in the anthropics/life-sciences repository, use nothing beyond the Python 3 standard library.